The documented example for `anthropic_rbac_group_member`, the Anthropic Terraform provider's resource for a User's membership in an RBAC Group, fills its two arguments in different ways. It sets `rbac_group_id` by reference to the `id` of an `anthropic_rbac_group` resource, and it sets `user_id` to a literal string, a sample ID that begins with `user_`.

```terraform
resource "anthropic_rbac_group_member" "example_rbac_group_member" {
  rbac_group_id = anthropic_rbac_group.example_rbac_group.id
  user_id       = "user_01WxYzAbCdEfGhJkMnPqRsTu"
}
```